**Callback timeout in `main.log`**

A callback timeout, recorded in Claude Desktop's `main.log` during sign-in to a managed MCP server, has two possible causes: the user didn't finish signing in within the time allowed, or the authorization server rejected the redirect URI. Check the registered redirect URI, which is `http://127.0.0.1:53280/callback` by default, then sign in again. Users have 30 minutes to finish in the browser, or 120 seconds before Claude Desktop 20.3155.0. A sign-in started from a test in the in-app configuration window must finish within 120 seconds in every version.